A developer loading Claude organization events into a warehouse has started writing a separate parser for every event kind, and much of the code repeats. He wonders whether a common base record would work.

It would. Organization-level activities in the Compliance API feed (`GET /v1/compliance/activities`), including `org_creation_blocked`, `org_data_export_started`, `org_data_residency_updated`, `org_deletion_requested` and `org_directory_resync_started`, share one set of fields:

- `actor`, which takes one of several shapes such as APIActor, UserActor or UnauthenticatedUserActor
- optional `type`, which defaults to the activity's own name
- optional `id` and `created_at` strings
- optional `organization_id` and `organization_uuid`, each a string or null

He can parse these once and add the extras per type, such as `reason` on `org_creation_blocked` or `resync_uuid` on `org_directory_resync_started`. Among the shared fields only `actor` is not marked optional, so the other columns should accept missing values.